**Finding entries whose patterns Linux skips**

Write rules on Linux cannot be patterns: in `allowWrite` and `denyWrite`, a pattern beneath a folder with glob characters in its name is skipped. To see which configured entries are affected, an embedder can ask for a list covering each unmarked write entry with such characters and each read entry whose pattern is skipped. Entries appear in that list even when they are applied as a path. Anthropic Sandbox Runtime (srt) provides it through `getLinuxGlobPatternWarnings()`.

```ts
SandboxManager.getLinuxGlobPatternWarnings()
```